Once a quarter, the maintainer of a bus-fleet repair-log summarizer asks whether anything new could speed up its Claude API calls. Until now his method has been asking colleagues.

Two Claude Platform pages answer the question: the release notes, limited to entries dated since the release of the model his code runs now, and the features overview. Both are long, so searching them beats reading them whole. For each find he reads its own page and classifies it by what it changes:

- **Request and display setting**: aims to shorten the wait, or its visible part, without changing what the model can do.
- **Loop and output change**: alters what the model sees or writes.
- **Tradeoff**: exchanges dollars, capability or answers for seconds.

A new option faces the same quality eval as any known lever. He also notes which pages he scanned and the span of dates he actually read.